A Claude profile (in beta on Ultra plans) with many artifacts can be sorted into groups, for example one for games and another for trackers. You get as many as 20 groups, and together they can contain 100 artifacts at most. Any group with nothing in it is hidden from everyone except the profile's owner. These groups are called collections: on the profile, open an artifact's three-dot menu, choose "Add to collection," then select one you already have or "New collection."